Finding a skill, a connector, or a plugin in Claude used to mean choosing among three separate tabs, called Skills, Connectors, and Plugins. Anthropic's Claude changelog reported that those three tabs were replaced, so all three kinds of item now sit in one place. That single place is called the Plugins page.